To document how a company protected a claimed trade secret, five areas get examined: its NDAs, its access controls, its marking of confidential material, its exit interviews and return of materials when someone is terminated, and its trade-secret policy and training. For the NDAs, which may cover employees, contractors or counterparties, the questions are scope, signature and enforcement. This five-part checklist is the "Reasonable measures" step that Claude is told to follow in the trade secret mode of infringement-triage, a skill in the ip-legal plugin of Anthropic's claude-for-legal repository.